**I'm new to HR software and came across Remote while browsing plugins for Claude. I assumed it was purely a payroll company. Have I got that right?**

Payroll is only one part of it. According to Remote's listing in the Claude marketplace, Remote "operates global employment," and the listing names six areas under that heading: contracts, payroll, compliance, legal entities, org structure, and time off. Those areas make up the employment infrastructure to which Remote's connector, called Remote MCP, gives AI tools a connection. Payroll appears second in that list, alongside the five other areas.